**Decision guide: which Anthropic Python SDK version does your cloud platform need?**

The Anthropic Python SDK (anthropics/anthropic-sdk-python) gained its support for Vertex, Amazon Bedrock and Foundry in steps. Find the capability you depend on, and treat the release that introduced it as your minimum version.

**If you reach Claude through Vertex,** the endpoint decides the version:

| Vertex endpoint | Added in | Date |
|---|---|---|
| Global region endpoint | 0.56.0 | 2025-07-01 |
| US multi-region endpoint | 0.89.0 | 2026-04-03 |
| EU region | 0.94.0 | 2026-04-10 |

**If you reach Claude through Bedrock,** three releases matter. Version 0.56.0 (2025-07-01) began inferring the AWS Region automatically. Version 0.88.0 (2026-04-01) added authentication with a Bedrock API key. Version 0.91.0 (2026-04-07) created the Bedrock Mantle client.

**If you reach Claude through Foundry,** start from version 0.74.0 (2025-11-18), which added the Foundry SDK.

**Then check the HTTP client features your code relies on.** The `follow_redirects` request option arrived in 0.53.0 (2025-06-09), aiohttp support in 0.55.0 (2025-06-23), and support for file upload requests in 0.61.0 (2025-08-05). The first two predate every platform release listed above. File upload requests came later than 0.56.0, so a project that uses the Vertex global region endpoint and also makes file upload requests needs 0.61.0 rather than 0.56.0.

**When one codebase serves several platforms,** take the highest number. A service that combines Foundry, Bedrock API key authentication and the Vertex EU region has candidates 0.74.0, 0.88.0 and 0.94.0, which makes 0.94.0 its minimum.